Keeping the environment key out of the pods where agents work is part of the isolation design for self-hosted Claude Managed Agents (beta) on Kubernetes: the dispatcher, which claims work and starts pods, is the key's sole holder. Sessions are further separated by gVisor, network policies, and a filesystem and resource limits for each pod. These protections come with Anthropic's `cma-sandboxes` Helm chart.